Until Monday, Claude's sessions could submit data to a ticketing service at `example.com` with `POST`, because the environment permitted it. Then Marcus, an operations lead, added an allow rule naming that host, and the submissions began to fail while reads still worked.

This is how a Bundle Domain, the network rule of a Claude Tag Bundle, behaves. An allow for a named host covers just `GET`, `HEAD` and `OPTIONS` by default, and it also stops any other method that only the environment had allowed. Adding the rule narrowed what the sessions could do on that host.

When calling Create Bundle Domain in the beta Claude API, Marcus needs to list the methods he wants in `match.methods`:

```json
{
  "action": {"type": "allow"},
  "match": {
    "hosts": ["example.com"],
    "methods": ["GET", "HEAD", "OPTIONS", "POST"]
  }
}
```